A manufacturer plans to announce on Monday morning that engineers can search their SharePoint files from Claude Desktop. On Friday afternoon, the project lead, Farid, has finished everything in Microsoft Entra and believes nothing depends on anyone outside the company.

One step does. The remote Microsoft 365 connector for Claude Desktop on 3P is hosted by Anthropic, which maintains an allowlist of tenant and client IDs that may call the connector service. Farid has to send two values: the Directory (tenant) ID, and the Application (client) ID of the desktop client app registered in the tenant for Claude Desktop to sign in as. He can email them to his Anthropic representative or open a support ticket.

Allowlisting is typically completed within two to three business days, so he moves the announcement. Until then, sign-in succeeds but the connector returns *Client application is not authorized for this resource*.